# Five Compliance Frameworks Compared in the Operations Plugin

The `compliance-tracking` skill of the Operations plugin, published in Anthropic's repository anthropics/knowledge-work-plugins, gives Claude a short table of five common frameworks. Each has a focus and a set of key requirements, and the summaries below are the skill's own.

| Framework | Focus | Key requirements |
|---|---|---|
| SOC 2 | Service organizations | Security, availability, processing integrity, confidentiality, privacy |
| ISO 27001 | Information security | Risk assessment, security controls, continuous improvement |
| GDPR | Data privacy (EU) | Consent, data rights, breach notification, DPO |
| HIPAA | Healthcare data (US) | PHI protection, access controls, audit trails |
| PCI DSS | Payment card data | Encryption, access control, vulnerability management |

PHI stands for protected health information, and DPO stands for data protection officer.

Two of the five carry a region in their focus: the skill ties GDPR to the EU and HIPAA to the US. SOC 2, ISO 27001 and PCI DSS are listed with no region.

The focuses also differ in kind. SOC 2 is described by a type of organization, ISO 27001 and GDPR by a field (information security and data privacy), and HIPAA and PCI DSS by a category of data, healthcare data in one case and payment card data in the other.

SOC 2 has the longest list, with five key requirements. GDPR has four, and ISO 27001, HIPAA and PCI DSS have three each. Access control is shared by HIPAA and PCI DSS, while encryption and vulnerability management appear only under PCI DSS, audit trails only under HIPAA, and continuous improvement only under ISO 27001.